**Q: Suppose we attach a client's encryption key today and wind the account down next year. Does archiving the workspace wipe the key from Anthropic's side?**

It doesn't. On Claude Platform, attaching a customer's key to a linked Enterprise Frontier Safeguards (EFS) workspace is permanent. You can't delete Anthropic's record of the key, even after you archive the workspace and delete the customer's user profile.

The key is optional, so settle the question before creating the workspace. If you registered one, select it in the Claude Console's **Create workspace** dialog or pass it as `external_key_id` in the Admin API request. With no registered key, leave it out. During the beta, talk to your Anthropic account team before you register a customer's key.